# Forum thread: "My research agent's numbers look broken"

**Post.** I run a multi-thread research agent on Claude Managed Agents (beta header `managed-agents-2026-04-01`) with a budget. It searched and fetched pages throughout, then paused with `budget_reached`. Three things look wrong: `web_fetch_requests` is `0`, my threads' costs don't sum to the session's cost, and the session's cost is higher than my cap.

**Accepted answer.** All three are normal behavior.

The fetch counter sits under `server_tool_use` in the `session.usage` event. Web fetch requests have no per-request charge and are not metered, which is why it reads `0`. Searches are handled differently. They show up in `web_search_requests`, and each one adds to list cost, the total priced at public list rates, at $10 USD per 1,000 searches.

On the sum, each thread retrieval response has its own `usage` with `list_cost` and `active_seconds`, but those per-thread amounts exclude the session's running-time cost and each is rounded separately. They will not total the session's `list_cost` exactly. The budget is enforced against the session figure, so use that one for anything related to the cap.

As for the overshoot, the cap is checked between model requests. The request that pushed the total over was admitted while the session was under the limit, and it completed before the pause. On a paused session, `usage.list_cost` therefore reads at `max_list_cost` or a fraction beyond it.

**Follow-up from the poster.** Which fields should my Java dashboard poll?

**Reply.** Read the session object's `budget` and `usage.listCost`. PHP uses that same spelling, C# and Go use `Usage.ListCost`, and Python uses `usage.list_cost`.